**Q: I'm designing arguments for several MCP prompts my team will run from Claude Code. Any format conventions worth following?**

Choose arguments whose values contain no spaces. Claude Code splits what a person types after an MCP prompt at each space, so a value with a space needs quotes. When someone forgets them, as in `next Monday`, the prompt gets only `next` and `Monday` is dropped without a warning. Space-free values mean nobody needs to type quotes.

For a date, ask for a form like `2027-03-01`:

```plaintext
/mcp__rooms__book_team_meeting 2027-03-01
```

When a value really needs several words, ask people to join them with hyphens, such as `design-review`. State the expected form in the prompt function's docstring so people know how to write each value.